**`sshHostSandboxUnavailable` and `sandbox.failIfUnavailable`**

`sshHostSandboxUnavailable` set to `refuse` in an organization's Claude Desktop configuration is one origin of the sandbox requirement for an SSH remote session, and `sandbox.failIfUnavailable` is the other. With the requirement in force, Claude Code exits as it starts on a host where the sandbox isn't available. The `sandbox.failIfUnavailable` setting can be in any of four places: Claude Code settings on the host, server-managed settings, a gateway's `code` settings, or a policy helper's output.